Henrik directs research operations at a materials company and is an Owner on its Claude Team plan. An engineer has just published her spectroscopy-fitting skill, a saved pipeline that others can run on their own data, to the organization. Henrik is looking through the admin list to switch it on for everyone and isn't sure which entry he should change.

On Team and Enterprise plans, a label in **Organization settings > Plugins** tells him. The published copy of a member's skill or plugin is the one not marked **Member**, and that is the copy an Owner configures for the whole organization. Henrik finds that copy, opens the menu at the end of its row, and selects **Default access**. He then picks **Added by default**, which lets members turn it off, or **Required**, which keeps it on.